**When an agent gets paused at night, I want the on-call engineer to click straight through from the email. What do I configure on self-hosted Claude Managed Agents?**

Set `console.url` to the address where people open the console on your server. The risk detection alerts link to that address:

```yaml
console:
  url: https://cma.example.com
```

It's easy to miss because it isn't among the three required email settings (`mail.host`, `mail.from` and `mail.recipients`). It has no default, and without it the alerts have no link.

Use an `https` address with no path. If your settings file already has a `console` section, add `url` inside it, since the server doesn't start when the file contains two `console` sections. Restart the server afterward.